# Where each plugin rule is decided: a map for Claude Tag Bundle automation

Update Bundle Plugins, part of the Claude Tag API beta for Claude Enterprise organizations, sets the plugins that a Bundle holds. Whether a new plugin is accepted depends mostly on choices made outside the request. The API tests only plugins that the Bundle doesn't hold yet. One failure returns `400` with `plugin_not_available`, and none of the request is stored.

**Decided by the plugin itself.** Your organization must own it, or Anthropic must publish it, which rules out a member's own plugin. Content scanning must not withhold it.

**Decided at the marketplace.** For a marketplace that Anthropic publishes, your organization must not have hidden it. Some plugins from Anthropic's marketplaces also wait on a step in claude.ai: adding the marketplace or approving the plugin.

**Decided by installation settings.** No group of members may have its own setting for the plugin. No administrator may have set it to `not_available`. When the plugin lacks an organization-wide setting, the marketplace default applies, and an administrator's `not_available` there blocks it. A `not_available` that appears because nobody picked a value blocks nothing.

**Decided for the whole organization.** With skills turned off in claude.ai, the only plugins that can pass are those Anthropic publishes for Claude Tag. An organization with restricted changes might be unable to add any plugin.

The same map governs a plugin that you removed and want back. Restoring it needs an organization with no restriction on changes, plus every condition above. Clearing a group setting or a `not_available` setting to get there can open the plugin to more members. Record the values beforehand, and restore them only when every Bundle holds the plugin again.